Searching court dockets and visualizing the search results are covered by two separate tools in the Bloomberg Law plugin, which connects Claude to Bloomberg Law MCP. The tool named for the search itself is `BLAW__docket_search`, while the one named for visualizing results is `BLAW__docket_visualize_search_results`. Like every other tool in this Claude marketplace plugin, they start with `BLAW__docket_`.